**Q: Archiving a Claude Managed Agents session is its own call, not the same thing as deleting it, right?**

Right. The beta Sessions API on the Claude platform has two distinct endpoints for these operations. Archive Session is a `POST` to the session's path with `/archive` added at the end. Delete Session sends the `DELETE` method to the session's own path, with no suffix.

```
POST   /v1/sessions/{session_id}/archive    Archive Session
DELETE /v1/sessions/{session_id}            Delete Session
```

Both take the `session_id` of the session in the URL, so the method and the `/archive` segment are what tell them apart. A plain `POST /v1/sessions/{session_id}` is neither of these; it is Update Session.